Alts-brief is the skill in Anthropic's Claude for Financial Advisors plugin that prepares a meeting-ready brief on a client's alternative investments, and it tells Claude to treat client data as confidential. The brief is written to a markdown file that carries client data, so Claude is to include only what is needed for the review at hand and nothing more.